As an agent loop on the Claude API grows longer, its requests accumulate old tool output and earlier turns. On a short session there is too little buildup for managing it to be worthwhile; the savings depend on the session being long. When outdated tool results are the burden, context editing clears them. When the problem is a loop hauling its full history into each request, automatic compaction and its threshold put a stop to that.